Only one kind of credential can hold the scopes that open claude.ai chats, files, projects and attachments to a Claude Enterprise organization through the Compliance API. Those scopes, `read:compliance_user_data` and `delete:compliance_user_data`, are granted exclusively on Compliance Access Keys (`sk-ant-api01-...`), which are created in claude.ai. A script that authenticates to these endpoints with an Admin API key (`sk-ant-admin01-...`) gets no data back; the call fails with 403 Forbidden.